The `single-agent-loop` skill, in Anthropic's single-agent-loop-kit repository, sets rules for paid eval runs. Beforehand, Claude states the size (tasks times reps) and a token estimate from `scripts/estimate.py`, which works from a run that was already measured. It says what the estimate rests on and how far to trust it. After the run, it shows the estimate next to what was used. Tokens are not turned into money unless the person gives their prices. Claude also says that the estimate leaves out its own usage while reading and editing, which the skill cannot measure.